**We compact long Claude conversations on demand, often right before the user goes idle. Can that compaction call serve as the template for our cache keep-alive?**

No, don't replay it. A keep-alive request renews the 5-minute prompt cache by resending an earlier Messages API request with `max_tokens` set to 0, and the API rejects any `max_tokens: 0` request that includes the top-level `compaction` parameter. A request made through compaction on demand carries that parameter.

In your keep-alive code, check the saved body for a top-level `compaction` field and skip the replay when it is present. A similar check is worth adding for `thinking.type: "enabled"`, structured outputs and a forced tool choice, which are rejected with `max_tokens: 0` as well.